Pasting an internal address into a form gets a property-management developer nowhere. The tenant-repairs app connects to Claude through an MCP tunnel in Claude Enterprise, and the **Token endpoint** field of its Tunnel OAuth configuration in claude.ai rejects the URL each time. That URL is on a different host from the sign-in page.

The field accepts exactly two kinds of URL:

- one under `tunnel.anthropic.com`
- one on the origin of the URL in **Authorization endpoint**

Any other address is refused. To send the token exchange through the tunnel, the developer routes the authorization server through the tunnel and then, with an Owner, puts that route's tunnel hostname in **Token endpoint** and in any **Registration endpoint**. Members have to connect again after those steps.